**What does cache pre-warming look like in the Python SDK?**

*New to Claude's prompt caching. Minimal Python for loading my system prompt before traffic arrives?*

Define the system prompt once, with an explicit cache breakpoint (`cache_control`) on its text block, and pass it to both Messages API calls:

```python
client = anthropic.Anthropic()

SYSTEM_PROMPT = [
    {
        "type": "text",
        "text": "...your long system prompt...",
        "cache_control": {"type": "ephemeral"},
    }
]

client.messages.create(
    model="claude-opus-5-6",
    max_tokens=0,
    system=SYSTEM_PROMPT,
    messages=[{"role": "user", "content": "warmup"}],
)

response = client.messages.create(
    model="claude-opus-5-6",
    max_tokens=1024,
    system=SYSTEM_PROMPT,
    messages=[{"role": "user", "content": "How do I implement a binary search tree?"}],
)
```

The first call writes the cache: `max_tokens=0` produces no output, and `"warmup"` is a placeholder that is never answered. The second call keeps the same model and `SYSTEM_PROMPT`, but uses a normal output budget and the user's actual message.